**Collecting plugin settings without hand-edited files**

A Claude Code plugin often needs something only the user can supply, such as an endpoint. Asking people to open `settings.json` and type it in is unnecessary, because Claude Code can present a dialog with one labeled field per value. The label comes from each option's `title`, and the text under the label comes from its `description`. The plugin author gets this dialog by listing the options in `.claude-plugin/plugin.json` under the key named `userConfig`.

```json
"userConfig": {
  "api_url": {
    "type": "string",
    "title": "API URL",
    "required": true,
    "description": "Base URL of your team's API"
  }
}
```